**For the Claude Desktop Code tab I just filter `app.entrypoint` on `claude-desktop`, correct?**

That filter is too narrow. In Claude Code's OpenTelemetry data, the Claude Desktop Code tab is represented by three `app.entrypoint` values that you group together: `claude-desktop`, `claude-desktop-3p` and `remote_desktop`. Filtering on only the first leaves out the sessions reported under the other two. Interactive CLI sessions use the value `cli`.

The `app.entrypoint` attribute is added to metrics and events when you set `OTEL_METRICS_INCLUDE_ENTRYPOINT=true`. With it in place, you can compare active users by counting distinct `user.account_uuid` values for `cli` and for the three Desktop values taken as one group.